**Does HIPAA eligibility in Claude Managed Agents get decided feature by feature, or once for the whole product?**

It applies to the whole product. Claude Managed Agents is not eligible for HIPAA, and that status extends to all Managed Agents sub-features. Async tools, the beta feature that lets an agent keep working and replying while its tool calls run, are one of those sub-features, so they are not eligible either.

You don't need to compare sub-features in search of an eligible one, and a session is in the same position whether you create it with `async_tools` set to `{"type": "enabled"}` or without it. HIPAA is a separate item from zero data retention (ZDR). The ZDR status for async tools has an exception for self-hosted Managed Agents under Legacy ZDR, while the HIPAA status is stated with no exception.